Gaining administrative features does not have to mean giving up Zero Data Retention (ZDR) for Claude Code. A team whose ZDR currently runs through pay-as-you-go API keys can contact its Anthropic account team to arrange a move that keeps ZDR in place and adds those admin capabilities. The plan it moves to is Claude for Enterprise.